`tracking_fields:read:admin`, `tracking_fields:write:admin` and `tracking_fields:master` form the TrackingField category of Zoom's classic OAuth scopes. The read scope covers "List tracking fields" and "Get a tracking field". The write scope covers "Create a tracking field", "Update a tracking field" and "Delete a tracking field". The master scope, described as "View and manage sub account user tracking fields", covers all five APIs. These entries appear in `classic-scopes.md` in the Zoom plugin of Anthropic's knowledge-work-plugins repository.